**Q: For a success-rate endpoint in the clinical-trial-protocol skill, I type the rates as percentages, like 60 and 75, yes?**

No, the skill asks for proportions between 0 and 1. A success rate is a binary endpoint, and Step 4 of Anthropic's clinical-trial-protocol skill has Claude request the expected proportion in the control group and the expected proportion in the treatment group. A 60% control rate is entered as 0.60 and a 75% treatment rate as 0.75. The control prompt reads:

```
Please provide control group proportion (0 to 1, e.g., 0.60 for 60%): ___
```

Claude also asks you to choose superiority (the intervention is better than control) or non-inferiority (it is not worse than control), with superiority as the default.